A freelance analyst writes a weekly market note and loses an hour each time copying figures from several screens: the current price, the depth of bids and offers, chart data and derivatives numbers. She would like to request them from inside Claude.

The OKX-Global-ATK-Simple plugin in the Claude marketplace includes a connector to the OKX crypto exchange that can query this kind of data. Its listing names real-time prices, order books, candlesticks, funding rates, open interest, mark/index prices and 70+ technical indicators.

The coverage spans five kinds of market: spot, perpetual swaps, futures, options and tokenized stocks. The analyst can therefore look up spot prices and derivatives data through one connector. Access is read-only, which suits her work of gathering numbers. She adds the plugin with the "Add to Claude" link on its listing.